With one sprint to cut costs, the owner of a telescope-scheduling agent asks which change pays most. The agent loops for about 40 turns per job on the Claude API, checking targets and weather windows.

Prompt caching comes first. In Anthropic's published measurements it was the largest single cost lever on every model and benchmark tested, and at high hit rates it cut agent-loop cost several-fold.

The reason lies in how loops bill. Every turn resends the system prompt, tool definitions and all prior turns, so a 40-turn task sends its first turn 40 times, and cost grows with roughly the square of turn count. Caching leaves the resending in place but reprices cached content to the cache-read rate, a small fraction of base input that differs by model. The measured figures are directional, not guarantees, so the owner should validate them on real jobs.